**Sending an allow and a deny with `client.beta.sessions.events.send`**

`client.beta.sessions.events.send` takes a session ID and an `events` list in the Python SDK. For Claude Managed Agents (beta), each `user.tool_confirmation` entry answers one tool call whose `evaluated_permission` is `ask`. Since one request may hold several confirmations, this example approves one call and denies another with a reason:

```python
client.beta.sessions.events.send(
    "sesn_011CZkZAtmR3yMPDzynEDxu7",
    events=[
        {
            "type": "user.tool_confirmation",
            "tool_use_id": "sevt_011CZkZbMpR8aS3Wtv5Yq2Ln",
            "result": "allow",
        },
        {
            "type": "user.tool_confirmation",
            "tool_use_id": "sevt_011CZkZcNqT9bT4Xuw6Zr3Mo",
            "result": "deny",
            "deny_message": "Do not create issues in the production project. Use the staging project.",
        },
    ],
)
```